**Set `desktopHome` to `Standard`. Users lost chats and tasks. Why?**

The capital letter did it. Claude Desktop on 3P (third-party deployments) accepts exactly `standard` or `off` for `desktopHome`, the key that controls Unified Claude (chats and tasks in one view). Any non-empty value that the app doesn't recognize, `Standard` included, is read as `off`. That leaves only Code, or nothing where Code is off. Correct it to lowercase:

```json
{"desktopHome": "standard"}
```

Leaving the key out behaves differently from mistyping it. When `desktopHome` is unset, the app reads `standard`, so Unified Claude is on by default and a typo turns it off.